**Running one `ant` command under a named profile**

Suppose a shell already exports `ANTHROPIC_API_KEY` or `ANTHROPIC_AUTH_TOKEN`, and a single Claude API command should run under a named profile instead. In the latest version of the `ant` CLI, unsetting those variables is unnecessary, because a profile chosen on the command line wins over both. The global flag that makes this per-command choice is `--profile`, followed by the profile's name.